**Language-based script organization**

Language-based organization groups a Claude Code plugin's scripts by programming language. Under `scripts/`, each language has a subdirectory, such as `bash/` for `build.sh`, `python/` for `analyze.py` and `javascript/` for `bundle.js`. The plugin-structure skill, part of the plugin-dev plugin in anthropics/claude-plugins-official, recommends this pattern for multi-language scripts, different runtime requirements and language-specific dependencies.